Two kinds of declaration suit a Java class that defines the shape of Claude's JSON answer: a top-level class, and a nested class declared `static`. Check this before wiring the class into a structured outputs request with the Claude Java SDK, since a nested class without the modifier falls outside both forms. The guideline covers the schema classes used with the builder method `outputConfig()`.

```java
// Top-level class
class Book {
    public String title;
    public String author;
}

// on MessageCreateParams.builder():
// .outputConfig(Book.class)
```